**Q: I run an engineering group, not a security team. Is Anthropic's "Cyber at the Frontier, Level 1" workshop only for security staff?**

No, Anthropic also names engineering leaders who own the security of their code as an intended audience. The other audience is security individual contributors and leaders, ranging from engineers and analysts to managers, directors and VPs. Anthropic lists the fields they come from as application security, security operations, cloud and infrastructure security, IT, and risk and compliance. If you are responsible for the security of the code your group writes, you fit the audience that Anthropic describes.